Before each firmware release, a hardware lab's checklist agent opens follow-up items in Linear through Linear's MCP server. All the lab manager can hand over is one key string, and the engineer is unsure how to store a secret that comes with nothing to renew it.

A `static_bearer` credential fits. In Claude Managed Agents (beta), this vault credential type is for MCP servers that accept a fixed bearer token: an API key, a personal access token or something similar. No refresh flow is needed. Using the Python SDK, with `vault` being the manager's vault of credentials:

```python
bearer_credential = client.beta.vaults.credentials.create(
    vault_id=vault.id,
    display_name="Linear API key",
    auth={
        "type": "static_bearer",
        "mcp_server_url": "https://mcp.linear.app/mcp",
        "token": "lin_api_your_linear_key",
    },
)
```

Three fields make up `auth`. The token is injected when the agent connects to that URL, and API responses never return it.